**Q: My Claude API provider block sets `organization_id` and `profile`. Can I just add `platform = "bedrock"` and keep the rest?**

No, both of those have to go. Five arguments of the Anthropic Terraform provider aren't available on Claude Managed Agents on Amazon Bedrock:

* `organization_id`
* `profile`
* `api_key`
* `auth_token`
* `base_url`

Authentication on this platform uses AWS credentials, from the default AWS credential provider chain or from the profile in `aws_profile`. A block with just the required arguments looks like this:

```hcl
provider "anthropic" {
  platform       = "bedrock"
  aws_region     = "us-east-1"
  aws_account_id = "123456789012"
}
```

You can add `workspace_id` to name an Amazon Bedrock project. Without it, the provider uses `default`.